**Connecting GitHub, GitLab and other repositories for ongoing scans**

Code hosted on GitHub, including GitHub Enterprise Server, is connected through the Claude GitHub app, while code on GitLab or another Git provider is connected with an access token. Each repository is added to a project the team has created and gets its own choice of branch and scope. This is how a team starts continuous monitoring in Claude Security, in the version Anthropic released on October 21, 2026.